**How do I log what the advisor told the executor?**

*I'd like to see the guidance while debugging my Claude API agent. Where in the response is it?*

Look in the response's `content` (`Content` in the C# and Go SDKs) for an `advisor_tool_result` block. That block carries the advice from the advisor tool (beta, header `advisor-tool-2026-03-01`), in which an executor model consults a higher-intelligence advisor model. Whether you can read it depends on the advisor. With `claude-opus-5-6`, the advice is encrypted: the executor can read it, but your application can't. To read the text yourself, set the tool's `model` to `claude-opus-4-8`, with an executor that forms a valid pair with it:

```json
{"type": "advisor_20260301", "name": "advisor", "model": "claude-opus-4-8"}
```